A backend developer named Tunde is writing a script to look up which workspaces a bot identity has joined. He plans to reuse the Admin API key already stored in his team's tooling, since it seems like the obvious credential for an organization-level lookup.

That key will not work for this call. The Claude API's List Workspaces For Service Account endpoint, `GET /v1/organizations/service_accounts/{service_account_id}/workspaces`, does not accept Admin API keys. It requires an OAuth access token that has the `org:admin` scope.

Such a token comes from one of two places. Tunde can sign in from the command line and request the scope:

```bash
ant auth login --scope org:admin
```

The other route is a workload identity federation rule. Whichever he chooses, he sends the resulting token in the `Authorization: Bearer` header of the request.